**`client.beta().compliance().review().items()` in the Anthropic Rust SDK**

`client.beta().compliance().review().items()` is the Anthropic Rust SDK's beta accessor for compliance review items, and `retrieve` is its only method. The method takes `ItemRetrieveParams`, sends `GET /v1/compliance/review/items/{item_id}`, and returns a `BetaComplianceReviewItem` when awaited. There is no `list` method for compliance review items, so this accessor reads one item at a time by its `item_id`.

```text
client.beta().compliance().review().items().retrieve(ItemRetrieveParams)
    GET /v1/compliance/review/items/{item_id}  -> BetaComplianceReviewItem
```